To keep a replay harmless, an engineer on a fleet-dispatch agent plans to delete the `tools` array from every saved Claude Fable 5.1 request before resending it.

Deleting it would spoil the measurement. Under preserved thinking, each `thinking` block's `signature` records the top-level `system` prompt, the set of `tools` and all earlier messages. The tool set is part of what the API compares, so removing even one tool turns every request into a `tool_set_changed` break, and the real problems disappear among false ones.

`tool_choice` is the right control, because it lies outside the compared prefix. Setting `tool_choice` to `none` on every request that declares tools means that no tool can be called during the replay, whether server-side or the agent's own, while the tool definitions stay as captured. `drop_block_probe.py` applies this setting itself on each such request.